**Q: I've used AI for a while and always check its output before relying on it. Where does that habit fit in the 4D Framework for AI Fluency?**

That habit is Discernment, which the framework defines as critically evaluating AI's work. It is one of the four competencies, next to Delegation, Description and Diligence.

Discernment is paired with Description, the skill of communicating effectively with AI systems, in the Description-Discernment loop. That loop guides effective day-to-day interactions with AI, while the separate Delegation-Diligence loop guides higher-level decisions about when to use AI. For teachers, Claude Academy's AI Fluency for K-12 Educators course compares Discernment to evaluating student work and curriculum materials, which draws on very similar skills.